Walkthroughs are a feature of Claude Sheets, the spreadsheets with tabs and formulas that Claude builds from a chat request. A walkthrough is a step-by-step tour of a large sheet, and Claude is the one who gives it. Anthropic included walkthroughs in the list of features that users could newly use when it announced the general availability of Claude Sheets in the Claude changelog.